**Q: I logged yesterday's client call with the wrong follow-up date. My understanding is that the legal-clinic comms log won't let me change the old entry and I have to add a correction. Is that so?**

Yes. The `/client-comms-log` skill in the legal-clinic plugin of Anthropic's claude-for-legal repository is append-only, meaning entries are added but past ones are not edited. When an entry is wrong, the fix is to write a new entry that references the mistaken one and corrects it. In your case, that new entry would point to yesterday's call and give the right follow-up date, while the original stays as written. The skill's documentation gives the reason: "The integrity of the log depends on not rewriting history."